**Get Queue Statistics (Claude API beta)**

Get Queue Statistics is an endpoint in the Claude API beta reference that returns statistics about the work queue for an environment. It is a `GET` request, and the `{environment_id}` placeholder in its path takes the ID of the environment whose queue is being examined.

```
GET /v1/environments/{environment_id}/work/stats
```

The endpoint shares the `/work` path segment with the operations that list, retrieve, update and stop an environment's work items.